**`session.thread_status_idle` as the read loop's exit**

`session.thread_status_idle` is the event on which a client should leave its read loop when consuming live previews from a thread stream in Claude Managed Agents (beta). Previews are text deltas requested with `event_deltas[]`, and the client assembles them in an accumulator. Each connection gets its own accumulator. On exit, check the event's `stop_reason`, since an idle thread may be awaiting input or paused at the session's shared budget with `budget_reached`.